Two prompts appear on top of each other in the terminal of a database migration tool, and the engineer can't tell which one her "y" answered. Overnight, nobody is there to answer at all. The tool uses a Claude Managed Agents session with async tools, where calls can run at the same time, so several approval requests may arrive together.

A `threading.Lock` around the approval step shows a person one request at a time. The step should also fail closed: an exception in the approval code produces `"deny"`, and so does an unattended run. In Python, with the beta sessions API:

```python
approval_lock = threading.Lock()

def confirm(call) -> None:
    try:
        with approval_lock:
            result = "allow" if approve(call) else "deny"
    except Exception:
        result = "deny"
    reply = {"type": "user.tool_confirmation", "tool_use_id": call.id, "result": result}
    client.beta.sessions.events.send(session.id, events=[reply])
```

`approve()` is her own function, and it returns false when no person is present.